Two preparatory steps can come ahead of any code change for Claude Sonnet 5.6. For an application that runs through a cloud platform, the model ID and setup for that platform should be checked first. To learn what the move would break while leaving source files untouched, a developer can hand Claude this command:

```text
/claude-api list what breaks moving to claude-sonnet-5-6. Don’t edit code.
```